**Making a clean settings file beside the old folder on a Claude Desktop SSH host**

An administrator who must replace the settings folder for Claude Desktop SSH remote sessions first needs a clean copy next to it, holding a `settings.json` that sets the host's time limit. The value `60` for `unattendedLimitMinutes` below is a placeholder for the administrator's own number. As root on the host:

```bash
case $(stat -f -c %t /etc) in ef53 | 58465342 | 9123683e | 2fc12fc1) ;; *) echo "these lines are not for this kind of /etc"; false ;; esac &&
mkdir -m 0755 /etc/claude-desktop-ssh.new &&
printf '%s\n' '{"unattendedLimitMinutes": 60}' > /etc/claude-desktop-ssh.new/settings.json &&
chmod 0644 /etc/claude-desktop-ssh.new/settings.json
```

If the `echo` message appears, go no further. A folder already at the target path makes `mkdir` complain; rename it, then run everything again. The result is `/etc/claude-desktop-ssh.new`.